Raising the effort level to `xhigh` or `max` changes two things about a summarization request: `max_tokens` should be 64,000 or higher, and the response should be streamed. At other effort levels, 16,000 or higher is the figure to use. The reason for these floors is long summaries, combined with a limit that covers the whole call and returns no summary once it is hit. Both numbers are the guidance for Claude Opus 5.6 (`claude-opus-5-6`) when it runs on-demand compaction, the Claude API beta under `compact-2026-09-04`.